**Four risks around agents' access tokens, and the rule for each**

A self-hosted Claude Managed Agents deployment signs workload authorization grants (JWTs) and trades them at an OAuth authorization server for access tokens, which its agents present to an MCP server. These notes cover what happens from the moment a token is issued.

**Risk 1: an MCP server calls the deployment's API.** This arises when one authorization server issues both agents' tokens and the deployment's single sign-on tokens. The administrator obtains the `audiences` of the deployment's `auth.issuers` entry and keeps those values out of agents' tokens. More generally, each token gets an audience accepted only by the MCP server named in the request's `resource` parameter. Tokens are short-lived bearer tokens, and no refresh token accompanies them.

**Risk 2: the MCP server acts on a bad token.** Verification or introspection comes before any action, and it covers issuer, expiry, scope, and audience. When the token is absent or invalid, the answer is `401`. When the needed scope is missing, the answer is `403`.

**Risk 3: a tool runs twice.** Those two status codes belong to the period before a tool starts. From the start onward, the MCP server reports a failure of any kind as a tool error. If it doesn't, the deployment can send the request again, and the tool executes a second time.

**Risk 4: a token ends up in tool output.** The MCP server leaves tokens out of both tool results and tool descriptions.

The first rule is the job of the authorization server's administrator, and the other three fall to the MCP server's owner.